A restaurant chain's assistant should count inventory across all locations only once per shift. To prevent a second count, the developer removed the counting tool from `tools` after Claude's first call, and the next request came back with a 400 error.

The count is an async tool call on the Claude API: the application answered it with a running result and sends the totals later as a late result. Such a tool's definition has to be present in every later request of the conversation, and that holds even after the call has ended. Without the definition, the request returns a 400 error.

The supported way to stop Claude from calling the tool is mid-conversation tool changes, with the definition left in place. The history has a matching rule: while the count is running, the call and all of its results must stay in `messages`.